**`status` query parameter (List API Keys, Claude API)**

`status` is an optional query parameter of `GET /v1/organizations/api_keys`, the Claude API's List API Keys endpoint. It filters the list by API key status and accepts one of four values: `"active"`, `"archived"`, `"expired"` or `"inactive"`. This request asks for the keys whose status is active:

```bash
curl "https://api.anthropic.com/v1/organizations/api_keys?status=active" \
    -H 'anthropic-version: 2026-10-21' \
    -H "Authorization: Bearer $ANTHROPIC_API_KEY"
```